**Design note: state to keep while a Claude stream is open**

A service that streams from the Claude Messages API should decide what it retains as events arrive. Two needs drive this design: surviving interruptions and reporting token usage.

**Retain received content.** For Claude 4.5 models and earlier, such as `claude-opus-4-5-20251101`, a stream cut off by network trouble, a timeout or another error can be resumed at the break. Resuming spares the service from re-processing the full response. The procedure has three steps:

1. Save everything that arrived successfully before the failure.
2. Build a continuation request, meaning a new API request in which the saved partial response forms the beginning of a new assistant message.
3. Stream that request to receive the rest of the response.

The placement in step 2 is specific to those models. Claude 4.6 and later take the partial response in a user message that asks the model to continue. Tool use and thinking blocks can't be partially recovered, so resumption starts from the latest text block. An interrupted stream using structured outputs or strict tools is resent, with its partial output thrown away.

**Retain both usage reports.** Token counts appear in `message_start` at the beginning and in `message_delta` near the end, and with web search they can differ widely. In an example on `claude-opus-5-6` using the `web_search_20250305` tool, `input_tokens` was 2,679 in the first event and 10,682 in the later one. A service that saved only the opening count would have missed most of that reported input.